**Q: My Windows app got a success code back when it stopped a Zoom local recording. That means I already have the finished MP4 and its path, doesn't it?**

Not yet. In the Windows Meeting SDK example from the partner-built Zoom plugin (anthropics/knowledge-work-plugins), `StopRecording()` on `IMeetingRecordingController` returns an `SDKError`, not a path. After it returns `SDKERR_SUCCESS`, the app has to wait for the `onRecording2MP4Done` callback, which fires when MP4 conversion is complete and delivers the final file path.

```cpp
SDKError err = g_recordController->StopRecording();

if (err == SDKERR_SUCCESS) {
    std::cout << "Recording stopped" << std::endl;
    // Wait for onRecording2MP4Done callback for final file path
} else {
    std::cerr << "Failed to stop recording: " << err << std::endl;
}
```

The callback belongs to the recording event listener and has the parameters `bool bsuccess`, `int iResult` and `const zchar_t* szPath`, the last of which holds the path.